# How to speed up a Claude API help widget with a long product manual

This procedure fits an assistant that sends a lengthy manual in its prompt on every Claude API call while a customer watches the reply. Measure each step on your own workload, and confirm on your eval that quality held.

1. **Reorder, then cache.** Move the manual and other unchanging text to the start of the prompt and enable prompt caching. Keep per-request values such as the customer's question below the cache breakpoint, the marker that closes the cached prefix. Whatever varies above that marker is read cold. If your prompt turns out to be short, expect that the time gain may be invisible even though the cost drop is large.

2. **Send less.** Once caching works, reduce input tokens. Trim material that the task never uses, or defer it until it is needed. This step comes second, after caching.

3. **Check the first request after a lull.** If the widget sits idle overnight and the first morning question drags, three options apply: pre-warm the cache, choose a longer cache duration, or send keep-alives. You pay for all three. Skip this step when traffic is steady or the cached prefix is short, because neither case gains anything.

4. **Fill the silence.** When customers still face an empty box before the first word, stream the response, use the thinking display, add a status line, or run with no thinking up front. For a spoken interface, a holding phrase does the same job. Report these honestly: they improve the felt wait more than the real one. Time the first text after changing a display setting, since such a setting can delay it.